**Q: My `PostToolUse` hook on the Agent tool used to log subagent reports from Claude Desktop tasks. Now the reports are missing. What happened?**

Subagents in tasks changed with Claude Desktop v20.24353.0 (2027-01-05) for third-party (3P) deployments. Claude starts them only when users ask for them, and they work in the background, so Claude can answer messages in the meantime. In those tasks, a `PostToolUse` hook on the Agent tool receives the subagent's start, not its report, which is why your log no longer holds the reports.

Scheduled tasks were the exception: the change applied to tasks other than scheduled ones.